An outdoor-events company already has a Java class that wraps its forecast provider. A developer adding a Claude assistant wants it to reach that existing object without rebuilding the connection inside every tool. The beta tool runner in the Anthropic Java SDK, which runs tools whenever Claude calls them, suits this because the function in a `BetaRunnableTool` is a lambda.

A lambda can refer to objects that the application created earlier, such as a database client or an API wrapper. The input class only describes parameters, and the lambda connects them to the service:

```java
static class GetWeather {
    public String location;
    public String unit;
}

WeatherService weatherService = new WeatherService();

BetaRunnableTool getWeather = BetaRunnableTool.of(
    GetWeather.class,
    input -> BetaToolResultBlockParam.Content.ofString(
        weatherService.currentWeather(input.location, input.unit)));
```

`WeatherService` is the company's own class, and its `currentWeather` method returns a `String`, which `ofString` wraps as the tool's result.